**Branching a Claude Code session from the Claude app**

Someone working in the Claude app who wanted to fork a Claude Code session got that ability on September 15, 2026, with version 2.1.273. The result of the fork was a background session running on that person's computer. This addition covered sessions that had been started in one of two ways: with the `claude --remote-control` command-line flag or with the `/remote-control` command.